Two tempting shortcuts fail when reading who has signed off on controls in Security posture results from Claude Platform's Compliance API. Seeing an attestation object does not mean it is in effect, as the response also shows ones that are not. Seeing `null` does not establish that nobody attested: controls with status `not_evaluated`, `not_applicable` or `descriptive` always show `null`, and some other cases do as well. The field in question is `attestation` on each `controls[]` entry.